**We pay for Claude Enterprise by the seat. Is there a setting to flip before using the Spend Limits API? I went looking for "usage credits" and only see something about extra usage.**

That is the setting. Seat-based Enterprise plans must turn on usage credits in claude.ai Organization settings, and the toggle is labeled either **Turn on usage credits** or **Enable extra usage**. If you can't switch it on, ask your primary owner, an organization owner, or your Anthropic account team for help. The step applies only to seat-based plans: a usage-based Enterprise plan needs no usage-credits setup. In both cases the organization must be on a Claude Enterprise plan to use the Spend Limits API.